**Q: Can I export OpenTelemetry spans from only some of our Claude API workspaces, or from everything apart from a sandbox?**

Both are possible through the required `workspaces` parameter of a telemetry destination, which you create with the beta endpoint `POST /v1/organizations/telemetry_destinations`. It has three forms. One covers every workspace of the organization, an include form covers only the workspaces on a list, and an exclude form covers every workspace except those on a list. The exclude form fits your sandbox case.

Covering everything looks like this:

```json
{"workspaces": {"type": "all"}}
```

The `all` form doesn't take `workspace_ids`. Be careful when switching an existing destination over, because an update that sets `all` empties the destination's workspace list.